Should a reference from Claude land on one sentence inside a retrieved passage, or on units that you define? Answering that settles how to package results from a retrieval-augmented generation (RAG) system for the Claude API's citations feature. Leaving retrieved chunks unsplit, or controlling any extra splitting yourself, calls for custom content documents, whose blocks the API uses unchanged. Sentence-level references call for one plain text document per retrieved chunk.